**Q: I manage a sales team and noticed a skill called manager-report in the Common Room plugin. What does it cover?**

It shows a sales manager how their team uses Common Room. The skill belongs to the partner-built Common Room plugin in Anthropic's knowledge-work-plugins GitHub repository, which connects Claude to Common Room's MCP server. It produces a weekly or monthly team snapshot, 1:1 prep for one rep, coaching flags (inactive, researching but not sending, task backlog), a view of which plays the team worked, and trends. Any list in the report can be turned into a segment. Admins can also use it to report across teams. For pipeline, meetings or revenue tied to that activity, the skill's description points to a different skill, roi-attribution.